Resource metadata for a `skill://<skill-path>/SKILL.md` resource is covered by three recommendations in SEP-2640, the MCP Skills Extension created on 2026-04-23. `mimeType` SHOULD be `text/markdown`. `name` SHOULD be set from the `name` field of the `SKILL.md` YAML frontmatter, which equals the final segment of `<skill-path>`, the path locating the skill directory. `description` SHOULD be set from the frontmatter's `description` field. The skill's other files take the `mimeType` appropriate to their content.